After a flaky network transfer, operations engineer Wanjiru is unsure whether her downloaded copy of Anthropic's list file arrived whole. Her habit so far has been to open it and see whether the ending looks cut off.

A precise check is available from the Claude API's beta List Eligibility Lists endpoint, `GET /v1/user_profiles/eligibility_lists`, which platforms approved by Anthropic can call. Each eligibility list version it returns has a `file` field, a `BetaEligibilityListFile`, meant for checking a downloaded copy:

```json
"file": {
  "sha256": "9f86d081884c7d659a2feaa0c55ad015a3bf4f1b2b0b822cd15d6c15b0f00a08",
  "size_bytes": 5641440
}
```

`size_bytes` is the length of the file in bytes. `sha256` is the SHA-256 hash of the file's bytes, written as 64 lowercase hexadecimal characters. Wanjiru measures her copy's length, computes its SHA-256, and compares both with the values for that version.